Picking the request-parameters import in a Java program for the Claude API starts with one question: which client path does this code call? For `client.beta().messages()`, the answer is `com.anthropic.models.beta.messages.MessageCreateParams`. For `client.messages()`, it is `com.anthropic.models.messages.MessageCreateParams`. The Java SDK ships both under the same class name, `MessageCreateParams`, so choosing by name alone can bring in the version that belongs to the other path.

```java
// beta endpoint: client.beta().messages()
import com.anthropic.models.beta.messages.MessageCreateParams;
```